Self-hosted Claude Managed Agents fits two requirements, and either one is enough. The first is storage on your infrastructure: you must keep agents, sessions, and session history yourself. The second is a choice of inference provider, so that model calls go to Amazon Bedrock, Claude Models on Google Cloud (Google managed), Microsoft Foundry, or your own model gateway. When the only need is for tools to run on your infrastructure, use self-hosted sandboxes instead, where Anthropic runs the service.